A new session sent to a self-hosted environment with Claude Code's `--environment` flag can carry labels in `key=value` form for the orchestrator's `--hook-label`. Each label is supplied through `--metadata`, and repeating that flag adds further labels. Here the label is `size=large` and the environment ID is `ccpool_abc123`:

```bash
claude -p "Run the build" --environment ccpool_abc123 --metadata size=large
```

Secrets must be kept out of labels, and Claude Code v2.1.328 or later is needed for the flag.